**Why an older MCP client may reject a tool result or schema**

An older Model Context Protocol (MCP) client can break when a server puts `[1, 2, 3]` or `42` in a tool result's `structuredContent`, since it was written to expect a JSON object there. Validation can likewise fail on an `inputSchema` that uses anything besides `type`, `properties` and `required`, composition keywords included. An updated server therefore cannot assume such clients accept these features. This asymmetry is described in SEP-2106 (created 2026-01-06, Final), which counts a post-SEP server as compatible with a pre-SEP client only for object-typed `structuredContent`.